**Accepting, ignoring or silencing plugin hints in Claude Code**

A Claude Code user who leaves a CLI's plugin suggestion unanswered for 30 seconds is treated as having answered **No**. To get the plugin at user scope, the user picks **Yes, install**. To stop all later hint prompts for themselves, the user picks **No, and don't show plugin installation hints again**. These options belong to the **Plugin recommendation** dialog, triggered by a CLI's `<claude-code-hint />` tag.